**We list chats across the whole organization with the Compliance API, and I want a "previous page" button. Can I just pass `before_id`?**

Only on per-user queries. `GET /v1/compliance/apps/chats` pages backwards when you pass the response's `first_id` cursor as `before_id` on the next request, but that is supported only when `user_ids[]` is set. An org-wide query, meaning one that omits `user_ids[]`, does not accept `before_id`, so your listing can move forwards only, by passing `last_id` as `after_id`.

If you scope the request to specific users, at most 10 per request in `user_ids[]`, backward paging is available. Treat `first_id` as an opaque string either way, since its format may change without notice.